**Reusing existing AWS credentials from Go and Java for Claude**

*Both our Go worker and our Java API already authenticate to AWS. How do the Anthropic SDKs pick that up for Bedrock?*

Each one uses the default AWS credential provider chain, enabled when you build the client. Go passes an option from the `github.com/anthropics/anthropic-sdk-go/bedrock` package:

```go
client := anthropic.NewClient(
	bedrock.WithLoadDefaultConfig(context.Background()),
)
```

Java sets a backend from `com.anthropic.bedrock.backends.BedrockBackend`:

```java
AnthropicClient client = AnthropicOkHttpClient.builder()
    .backend(BedrockBackend.fromEnv())
    .build();
```

Neither snippet contains keys. For Claude models numbered 4.6 or lower on Amazon Bedrock, pin the SDK version you use today: the latest version defaults to API version `2026-10-21`, which those models don't support there, and requests can fail with a 400 error.